Dmitri built a server that connects Claude to his company's scheduling service and submitted it to the Claude directory as an MCP connector. He drew a flowchart assuming the submission moves through every stage in order, and he can't work out where it is now.

He opens the connector from the list of submissions in the Claude directory developer portal at claude.ai/directory/manage. A card at the top of the connector's page shows the status, one sentence about it, and the next step when there is one.

An MCP connector shows one of six statuses: **Draft**, **In review**, **Changes requested**, **Not approved**, **Approved** or **Published**. His flowchart needs correcting, because a submission doesn't pass through every one of them. The card tells him where his connector currently stands.